A compliance counsel at a mid-sized manufacturer opens her inbox each morning to a pile of agency announcements, and few of them affect her company. She wants alerts only for the ones that do.

The `regulatory-legal` plugin (Regulatory Counsel Plugin) in Anthropic's GitHub repository anthropics/claude-for-legal handles this through its `cold-start-interview` skill. The skill does three things: it builds her watchlist of regulators, indexes her policy library, and learns her materiality threshold, meaning the line she draws between what counts as "material" for her and what does not.

The skill states its reasoning directly: "Every regulator publishes constantly. Most of it doesn't matter to you." Once the plugin knows which regulators to watch and what "material" means in her setting, its monitor can surface signal instead of noise. She starts the interview with `/regulatory-legal:cold-start-interview`.